A data engineer at an insurance broker reads a Slack workspace through Terraform to find out how Claude takes part in conversations, and the field comes back empty. Nothing is broken. In the Anthropic Terraform provider's `anthropic_beta_claude_tag_slack_workspace` data source, the field is `settings.reply_mode`, which describes how Claude takes part in a channel. Its nested attributes are `always_awake`, `automatic`, `mention_only` and `thread`.

Only a channel stores a reply mode, and no settings level passes one on, so `reply_mode` is always null on a workspace. That sets it apart from settings such as `model` or `guest_policy`, which the nearest settings level that sets them decides. The engineer cannot learn a channel's reply mode from the workspace object, because the value belongs to the channel.